**Q: I use Claude, and I've always assumed that any government official who emails Anthropic can get a copy of someone's account records. Is that how it works?**

No. Anthropic PBC, the company behind Claude, discloses account records solely in accordance with its Terms of Service and applicable law. Those two things govern disclosure, so receiving an email from an official is not itself the basis for handing over records.

Anthropic does accept records requests by email from law enforcement agents who are authorized to gather evidence in connection with an official investigation. It asks those agents to identify their agency and a contact person, describe the legal inquiry, and attach relevant documentation such as a subpoena or warrant. Any disclosure that follows still has to accord with the Terms of Service and applicable law.